# Windows and macOS compared: Zoom breakout room controllers

The Zoom plugin's breakout rooms reference (part of its meeting-sdk skill in anthropics/knowledge-work-plugins) describes both desktop Zoom Meeting SDKs as working through a controller interface, a single object that exposes breakout room operations. The names differ by platform.

| Task | Windows (C++) | macOS (Objective-C) |
|---|---|---|
| Controller type | `IMeetingBreakoutRoomsController` | `ZoomSDKBreakoutRoomsController` |
| Obtained with | `pMeetingService->GetBreakoutRoomsController(nullptr)` | the meeting service's `getBreakoutRoomsController` |
| Join a room | `JoinBreakoutRoom(L"room-id")` | `requestJoinBreakoutRoom:` |
| Leave a room | `LeaveBreakoutRoom()` | `requestLeaveBreakoutRoom` |

The macOS sample adds `requestCloseAllBreakoutRooms`, which the reference marks as host only.

The Windows sample adds events and a room list. Code includes `meeting_breakout_rooms_interface.h`, subclasses `IMeetingBreakoutRoomsEvent`, and hands an instance to `SetEvent()`. The overridden `OnBreakoutRoomsStartedNotification` handles rooms starting.

```cpp
#include "meeting_breakout_rooms_interface.h"

class MyBreakoutRoomsEvent : public IMeetingBreakoutRoomsEvent {
public:
    void OnBreakoutRoomsStartedNotification(const wchar_t* stBID) override {
        wprintf(L"Breakout rooms started: %s\n", stBID);
    }
};

IMeetingBreakoutRoomsController* pController =
    pMeetingService->GetBreakoutRoomsController(nullptr);
pController->SetEvent(new MyBreakoutRoomsEvent());
```

For listing, `GetBreakoutRoomsInfoList()` returns an `IList<IBreakoutRoomsInfo*>`. Each item gives its name through `GetBreakoutRoomName()` and its ID through `GetBID()`.

Both samples include a join call, but the reference limits who may enter which room. A host can join any breakout room. A co-host can join only the rooms that the host has assigned. A regular participant does not have the ability to join any room at will.